Level 4 is the top rung of Anthropic's Claude Cowork maturity model, the five-level adoption ladder that begins at Level 0. It consists of creating a plugin for every department. A plugin in this sense is a curated, admin-provisioned bundle, and Anthropic's description of the level has Sales, Legal, Finance and Marketing each running one.